The retry logic in a volunteer-scheduling assistant throws away the approval code after any failed connection attempt and sends the charity's coordinator back to the start. The developer wrote it that way because the code is described as one-time.

One failure deserves different handling. In Linked billing, a Claude Platform beta where customers pay for Claude usage through their own Claude organization, the back end finishes linking by exchanging a one-time code for a connection. If the app has no default workspace, the exchange is refused with `unauthorized_client`, and that refusal doesn't use up the code.

The developer can set **Default workspace for platform auth mode OAuth tokens** on the app's **Client authentication** tab in the Claude Console and then send the same code again. The second attempt has to happen within the code's 5 minutes.